# Troubleshooting a native Claude Code install on Windows

Windows has two native install commands for Claude Code, one per shell, and two common errors come from running a command in the wrong shell. Read the prompt first: `PS C:\` means PowerShell, and `C:\` with no `PS` means CMD.

**Symptom:** `The token '&&' is not a valid statement separator`
**Cause:** The shell is PowerShell. Run the PowerShell command:

```powershell
irm https://claude.ai/install.ps1 | iex
```

**Symptom:** `'irm' is not recognized as an internal or external command`
**Cause:** The shell is CMD. Run the CMD command:

```batch
curl -fsSL https://claude.ai/install.cmd -o install.cmd && install.cmd && del install.cmd
```

**Symptom:** The install command appears to do nothing.
**Cause:** The native installer prints no progress during the download. After it completes, open a new terminal window and run `claude --version`, which prints a version number on a working installation.

**Symptom:** `claude` is `not recognized`, or `command not found` appears.
**Fix:** Verify your PATH, the list of folders that the shell searches for programs.

**Symptom:** Claude Code runs shell commands through PowerShell instead of its Bash tool.
**Cause:** Git for Windows is not installed. It is optional, and without it Claude Code uses PowerShell as the shell tool. Installing it is recommended on native Windows because it lets Claude Code use the Bash tool. A WSL setup does not need it.

**Symptom:** Search fails.
**Note:** Claude Code depends on ripgrep for search. The program is usually included with Claude Code, and Claude Code's search troubleshooting guide covers the cases where search does not work.